A finance manager at a furniture retailer asks her company's AI analytics assistant for revenue on one sofa line and gets a figure that disagrees with last week's report. Both numbers came from real tables.

Anthropic's data team described this problem in "How Anthropic enables self-service data analytics with Claude," published June 3, 2026, by Josh Cherry, Clement Peng, Johanne Jiao, Justin Leder and Chen Chang. They said that by far the most common failure of analytics agents is being unable to map a concept such as "revenue for product X" to the single correct table, column and metric definition. The usual cause is that several plausible candidates exist, each with a subtly different implementation. The team's stated goal is that an agent searching for a concept finds a single governed answer.